**Q: I'm new to this. When people say they built an "agent" with Claude, does that mean they scripted out every step it should take?**

No, scripting every step describes a workflow. An agent is set up without a rigid sequence. You supply two things: a goal, which is the outcome you want, and a set of tools, which are the actions Claude is able to call, such as getting the current date or setting a reminder. Claude takes both and produces a plan for using those tools to reach the goal. Claude Academy's course on Claude with Google Cloud's Vertex AI presents this as the approach for tasks where the steps aren't clear ahead of time, and notes that it has significant reliability and cost drawbacks.